A real-estate site has Claude import a large batch of listings through a custom tool. Halfway through, the developer wants Claude to learn how far the import has come without treating the job as complete.

Async tools on the Claude Messages API (Claude Opus 4.8 and newer) call this a progress update. It is a late result, meaning one sent after the first result that directly follows the call. It is also a running result, meaning it has `status: "running"`. The block reuses the import call's ID:

```json
{ "type": "tool_result", "tool_use_id": "toolu_01", "content": "Half of the listings are imported.", "status": "running" }
```

Because of that status, the call stays open. Without it the block would be a final result and would end the call. When the import completes, the application sends that final result for `toolu_01` with the outcome.